Team results for the elapsed-time technique (a time-matters sentence plus a clock like `[elapsed 252s]`) were smaller than the single-agent ones in Anthropic's Claude Opus 5.5 runs on the Claude API. The team, a lead able to start same-model helpers, took 17% less time at 20% lower cost on the typical DRACO research task and scored 1.6 points lower. On the typical Humanity's Last Exam question its time moved 3% or less, with no clear score change. Before the additions, the team already needed about half the single agent's time on the typical DRACO task and scored 3.3 points below it.